Text in a Claude API response isn't always a finished answer, because a safety classifier can end the response midway and leave a fragment behind. That fragment should be thrown away, and the user should see either the app's own message or the `explanation` supplied in `stop_details`. Doing this correctly depends on order: before touching the content, the code inspects `stop_reason` and treats the value `refusal` as a declined request.